**What does the Console verify before operator-only authentication goes off, and what's left to me?**

*I'm reviewing a runbook and want the responsibilities split clearly.*

Operator-only authentication is the Linked billing default (Claude Platform OAuth, a Beta Service) under which your operator service account bills linked customers without their tokens. The Claude Console checks three things about your app and nothing more: `billing:attribution`, `offline_access`, and a default workspace.

Two checks are yours:

* Your store has a refresh token for each linked customer.
* Requests sent with those customers' access tokens work.

Add a note about token loss to the runbook. After the setting change, losing a customer's refresh token means you can't bill that customer until they link again.